**The AI Fluency for pK-12 Train the Trainer kit**

The Train the Trainer kit belongs to the Claude Academy course "AI Fluency for pK-12: Train the Trainer". It collects, in a single place, everything that a facilitator needs to run an AI Fluency session for pK-12 educators. The estimated time to review the kit is about 10 minutes, so a person who plans to lead a session can look it over quickly before working with its materials.